**`page.data` from a memory listing (Python)**

`client.beta.memory_stores.memories.list` returns a page whose `data` items each expose `type` and `path`, in a stable order that the server defines. It belongs to the beta API for managing a Claude Managed Agents memory store, a persistent collection of text documents, directly from your code. Direct management suits correcting bad memories, building review workflows, and seeding content before any session runs.

```python
page = client.beta.memory_stores.memories.list(
    store.id,
    path_prefix="/",
)
paths = [item.path for item in page.data]
```